**Classifying Claude Enterprise spend by claude.ai project**

A Claude Enterprise organization that wants usage and cost split by claude.ai project, or by a label set on those projects, needs two APIs. The labels are called project tags. Setting them on projects, listing tag keys, and adding values to a key's list are done through the Admin API, in beta as of December 10, 2026. The split itself comes from the Usage and Cost Analytics API, whose project and project tag breakdown is a beta for Claude Enterprise organizations that have access to project tags.